Sampling parameters on Claude Opus 4.8 had to stay at their defaults from the model's launch on May 28, 2026. The rule covered `temperature`, `top_p`, and `top_k`: setting any one of them to a non-default value returned a 400 error. Claude Opus 4.7 behaved the same way, so the restriction was not new with this release. A request carrying a non-default `top_k`, as sketched below, was rejected.

```json
{ "model": "claude-opus-4-8", "top_k": <non-default value> }
```